**`CLAUDE_CODE_DISABLE_NONSTREAMING_FALLBACK` and the fallback limits**

`CLAUDE_CODE_DISABLE_NONSTREAMING_FALLBACK` is an environment variable added in Claude Code 2.1.83 on March 25, 2026. It disabled the non-streaming fallback, which Claude Code uses when streaming fails. That release also loosened the fallback's limits: the token cap rose from 21k to 64k, and the timeout rose from 120s to 300s (local), so that fallback requests were less likely to be truncated.